**Q: I'm new to raw video in the Zoom Meeting SDK on Windows. I have a frame object of type `YUVRawDataI420`. How do I get the pixels and the frame size out of it?**

The Windows reference in the partner-built Zoom plugin, part of Anthropic's knowledge-work-plugins repository, lists seven methods on `YUVRawDataI420`. For dimensions, `GetStreamWidth()` returns the video width and `GetStreamHeight()` returns the video height, both as `uint32_t`. The pixel data comes as three separate planes: `GetYBuffer()`, `GetUBuffer()` and `GetVBuffer()` each return a `char*` pointing to the Y, U or V plane buffer. `GetBufferLen()` returns the total buffer length as a `uint32_t`. The last method, `GetRotation()`, returns the rotation angle, and its return type is `int`.